# Decision guide: choosing a starting point for Claude Code productivity reports

The anthropics/claude-code-monitoring-guide repository and its Claude Code ROI guide offer several starting points for reports that pair Claude Code metrics with data from the project management tool Linear. The prompts rely on the Linear MCP, the server that connects Claude Code to Linear.

**If the numbers are already at hand,** use the guide's simplified prompt. It is a single `claude -p` call that asks Claude to analyze the team's velocity through the Linear MCP, combine it with metrics written into the prompt as JSON, and "Generate a comprehensive productivity report with visualizations." The example fields are `claude_code_sessions`, `total_cost`, `avg_session_duration` and `tool_acceptance_rates`.

**If the report should use live data,** follow the example script `fetch-claude-metrics.sh`. It queries the Prometheus metrics server and drops the results into the same kind of prompt. Each value is fetched like this, with 0 as the fallback:

```bash
TOTAL_COST=$(curl -s "http://localhost:9090/api/v1/query?query=sum(claude_code_cost_usage_USD_total)" | jq -r '.data.result[0].value[1] // "0"')
```

The script also derives a cost per token, dividing total cost by input plus output tokens:

```bash
echo "$TOTAL_COST / ($INPUT_TOKENS + $OUTPUT_TOKENS)" | bc -l
```

**If every metric and the detailed instructions are wanted,** open `report-generation-prompt.md`, which holds the complete prompt.

**If the aim is to preview the result,** read `sample-report-output.md`, a full generated report. The guide says that reports built from its template contain Linear ticket analysis, cost breakdowns with ROI calculations, actionable recommendations based on how the tool is actually used, and Mermaid visualizations of tool usage, costs and productivity metrics.